Unreadable objects are the result of three specific mistakes on a Google Cloud bucket that serves as customer-owned storage for Enterprise Frontier Safeguards (beta): disabling the encryption key or its versions, destroying them, or revoking the grant that the key gives to Cloud Storage. The key in question is the `HSM` Cloud KMS key created by the Terraform file `customer-bucket-setup-gcs.tf`. A separate rule forbids changing the bucket's default key.